**The Safety Cases API shows more notices than our bucket has files for. Did something fail to sync, and do existing notice files get updated later?**

A gap like that is expected. In Enterprise Frontier Safeguards (beta), a Safety Notice is a message from Anthropic about your Safety Cases or your organization, and Anthropic writes only some of them as files. The Safety Cases API lists every one, so use it when you need the complete set.

Notices that do become files are stored at `review-notices/<id>.json` on Amazon S3, where the `id` starts with `rvn_`, for example `review-notices/rvn_01Jt5Yw2MnQx8VbK4zRcHd6F.json`. On Google Cloud Storage, that path sits inside a folder named after your Anthropic organization ID. Anthropic never changes a Safety Notice file once it's written.